# Find the Bug: Four Broken Setups for Claude Platform on AWS

Each item tries to reach Claude Platform on AWS, Anthropic's service delivered through AWS infrastructure. Locate the mistake before reading the fix.

**A. TypeScript**

```bash
npm install @anthropic-ai/aws
```

*Fix:* the dedicated package is named `@anthropic-ai/aws-sdk`. Run `npm install @anthropic-ai/aws-sdk`, then write `import AnthropicAws from "@anthropic-ai/aws-sdk"` and `new AnthropicAws()`.

**B. C#**

```csharp
new AnthropicAWS()
```

*Fix:* `AnthropicAWS` is the Python name. C# gets its client from `dotnet add package Anthropic.Aws`, and the correct expression is `new AnthropicAwsClient()`.

**C. Ruby**, on a host that exports neither `AWS_REGION` nor `ANTHROPIC_AWS_WORKSPACE_ID`

```ruby
Anthropic::AwsClient.new
```

*Fix:* two things are wrong. `AwsClient` produces a `NameError`, since Ruby capitalizes all three letters. The argument-free form also depends on those two environment variables, which hold the AWS region and the Claude workspace ID. Either export them or pass the values: `Anthropic::AWSClient.new(aws_region: "...", workspace_id: "...")`. PHP offers the same choice between `new Anthropic\Aws\Client()` and `new Anthropic\Aws\Client(awsRegion: '...', workspaceId: '...')`.

**D. `ant` CLI**

A developer exports only `AWS_REGION`, runs an `ant` command, sees no error and reports that the tool is configured.

*Fix:* Anthropic's `ant` command-line tool routes to Claude Platform on AWS when both variables are set, with no client to construct. It doesn't throw over a missing workspace ID, so the quiet run showed nothing. Set `ANTHROPIC_AWS_WORKSPACE_ID` and check with `ant auth status`. Even then, `ant beta:worker` is excluded from this routing.